**Contents of a `MessageAccumulator` result**

The output of `MessageAccumulator` in the Anthropic Java SDK is a full Claude message with four parts: the content, the tool calls, the stop reason and the usage. All four are built from the streaming events that were passed to the accumulator, so text is only one piece of the result. The beta client, `client.beta().messages()`, uses `BetaMessageAccumulator` in its place.

```java
Message message = accumulator.message(); // content, tool calls, stop reason, usage
```

This call throws if part of the stream is still unread.